A neuroscientist has assigned cell types to some of her cells but not to the rest, and she wonders whether the unlabeled cells have to be thrown out. For scANVI, the scvi-tools model that is set up with cell type labels, they can stay. The data preparation reference in Anthropic's Bio-Research plugin says scANVI uses cell type annotations in `adata.obs["labels"]`, and that this column can include "Unknown" for unlabeled cells. `adata.obs` is the cell metadata DataFrame of the AnnData object. She enters "Unknown" for every cell without a type and names the column through `labels_key`:

```python
scvi.model.SCANVI.setup_anndata(
    adata,
    layer="counts",
    batch_key="batch",
    labels_key="labels"
)
```

The reference's own setup example uses `labels_key="cell_type"`. The value is the name of whichever column holds the labels.